Only some conversations of a bike-share support chatbot appear with Claude's side of the work in the monitoring tool. The export looks healthy, and the engineer suspects random loss. The bot passes a tracing header along from the company's gateway on every call.

That header is the thing to inspect. The Claude API's OpenTelemetry tracing produces spans, one for each model request and each tool use that the API runs, and delivers them to a destination configured for the workspace. It respects the sampled flag in the request's W3C `traceparent` header: when the flag is off, the API emits no span for that request. The engineer should look at the `traceparent` value sent on one of the missing conversations. If its sampled flag is off, the gap is expected. If the flag is on, the next check is whether an enabled destination covers the workspace.